**A dead link to an extension specification**

Priya's internal wiki points to the specification of the Model Context Protocol (MCP) `ext-skills` extension on its default branch. One morning the link is dead, and she wonders whether her integration will fail too.

The cause is a directory move. SEP-3392, "Extension Lifecycle" (created 2026-09-25, Final), classifies `ext-skills`, `ext-tasks` and `ext-server-card` as Beta and moves their specifications to `specification/beta/`. GitHub does not redirect a moved path, so links to the old locations on the default branch break.

Her running code is not affected by the move, because these three extensions keep their identifiers and wire behavior. To repair the wiki, Priya can point to the new path under `specification/beta/`, link to a tag or commit (such links do not break), or use the extensions page on the MCP website, which is the stable entry point.